An operations engineer at a farm-equipment marketplace tries to demote an admin in the company's Claude Console organization and receives a 400. He looks in `error.details.error_code` and finds no code to search for.

For an Admin API request about an admin, a 400 without a code points to two checks: the credential and the address it came from. An `ant` CLI sign-in token works only for an admin, and only from a listed address when IP allowlisting is on. A federation rule token never manages admins, even with `org:admin`. An API key works only if an admin has allowed API keys to perform sensitive actions, and a personal or service account key also needs an admin as its linked account.

If everything checks out, the organization might not support managing admins through the API. He should then try the change in the Claude Console.